**Q: I administer Claude Code for our team. Our managed `policyHelper` read an environment variable defined in each user's settings, and now it doesn't see it. Where should the variable go?**

Put it in the `env` of your managed settings, or set it in the shell that launches Claude Code. Version 2.1.323 (November 12, 2026) changed a `policyHelper` configured in managed settings so that it no longer takes environment variables from user settings files or from files passed with `--settings`. Anything the helper needs has to come from one of the two places that remain: managed `env` or the launching shell.